`client.organization.invites.create` is the Python SDK method that creates a Claude Enterprise invite through the Admin API:

```python
client = anthropic.Anthropic()

invite = client.organization.invites.create(
    email="newhire@example.com",
    role="managed",
    rbac_group_ids=["rbac_group_01UvWxYzAbCdEfGhIjKlMn"],
)
print(f"id: {invite.id}")
```

It returns an object with `type: "invite"` and an `id` beginning `invite_`. The remaining fields are `email`, `role`, `invited_at`, `expires_at`, `accepted_at`, `status` and `rbac_group_ids`. As long as the invite is pending, `accepted_at` is null.